# The Skills of the IP Counsel Plugin

The IP Counsel Plugin, `ip-legal`, is part of Anthropic's claude-for-legal repository on GitHub. It divides intellectual property work among eleven skills: cold-start-interview, cease-desist, takedown, clearance, fto-triage, invention-intake, infringement-triage, ip-clause-review, oss-review, portfolio and matter-workspace. Whatever a skill produces is a draft for attorney review, not a legal conclusion.

**Screening on the patent side.** FTO stands for freedom to operate, the question of whether someone else's patent blocks a product. The fto-triage skill flags the references that an attorney should read before launch. Its neighbor, invention-intake, looks at an invention disclosure and gives it a first-pass patentability screen on six points: novelty, obviousness, §101, bar dates, detectability and strategic value.

**Reviewing contracts and code.** Two skills examine material that already exists. The ip-clause-review skill reads the IP clauses in MSAs (master services agreements), SOWs (statements of work), licenses and contractor agreements. The oss-review skill goes through the open source licenses in a repository and checks them against the practice's open source software (OSS) policy.

**Responding to infringement.** Given an apparent infringement, infringement-triage decides among four courses: ignore it, send a soft letter, send a cease-and-desist (C&D), or file.

**Keeping clients apart.** Practices with several clients use matter-workspace to create, list, switch and close matter workspaces. Each client or matter is isolated, so context from one does not leak into another.

The remaining skills cover first-run setup, enforcement letters and notices, trademark clearance and registration tracking.